Credentials, a header and the right kind of organization are what it takes to start running Claude as an agent in a sandbox, whether Anthropic manages that sandbox in the cloud or you host it. The credentials can be for the Claude API or for a cloud platform offering the product. The beta header goes on each request to the product's endpoints. The organization cannot have HIPAA readiness enabled. With those in place, Claude Managed Agents (beta) is usable in either sandbox type without submitting an application to the beta.